**Q: Our study asks people to stay involved for a long time, and I worry about dropouts. Does the protocol template in Anthropic's Clinical Trial Protocol skill say anything about keeping participants around?**

It does. When a study requires long-term participation, the NIH/FDA clinical trial protocol template suggests describing the procedures you will use to enhance participant retention. It offers three examples: having multiple methods for contacting participants, sending visit reminders, and providing incentives for visit attendance. This description can appear in Section 5.5, "Strategies for Recruitment and Retention," or in the manual of procedures (MOP). The suggestion is conditional on the study needing long-term participation.